# Worked Example: Triage and Escalation with Anthropic's Customer Support Plugin

Two commands in Anthropic's Customer Support plugin deal with getting an issue to the right people. The README illustrates both.

**Triage.** The `/triage` command categorizes, prioritizes and routes a support ticket or customer issue. A support agent types:

```
/triage Customer says their dashboard has been showing a blank
page since this morning — they're on the Enterprise plan
```

The illustrated reply has three main parts. For structured categorization, it labels the issue a Bug in the Dashboard / Frontend product area. For priority, it assigns "P2 — High (core feature broken, enterprise customer)". For routing, it recommends Tier 2 Support, who would investigate browser and account specifics and then escalate to Engineering if the problem is reproducible. A suggested initial response follows.

P2 is one level of the P1-P4 priority framework covered by the plugin's `ticket-triage` skill, which also covers a category taxonomy, routing rules and duplicate detection.

**Escalation.** The `/escalate` command packages an issue for engineering, product or leadership, with full context, reproduction steps and business impact. The README uses a different incident for it:

```
/escalate API returning 500 errors intermittently — 3
Enterprise customers reported this week
```

In that illustration, the steps are to pull ticket history, identify the affected accounts, structure the reproduction steps, assess business impact and generate a structured escalation for engineering. The plugin's `escalation` skill covers the same territory: escalation tiers, a structured escalation format, impact assessment and follow-up cadence.